**Running without `BetaFallbackState`**

`BetaFallbackState` lets the Claude SDKs' client-side refusal fallback middleware (beta) remember which fallback entry took over after a refusal. With no state, every request starts at the model that you requested, whatever happened on earlier requests. The Python, TypeScript, C#, Java, PHP, and Ruby SDKs log one warning in that case. The Go SDK logs none.